**Q: Where does Claude's request to run my function show up, and how do I hand the answer back? The function takes no time at all.**

With the Claude Messages API, the call arrives in a `tool_use` block in Claude's response. For a call that finishes right away, your application reads that block, runs the function, and formats the answer as a `tool_result` block. In Python, the result looks like this, where `tool_use_id` identifies the call being answered and `output` is your function's text:

```python
result = {
    "type": "tool_result",
    "tool_use_id": tool_use_id,
    "content": output,
}
```

The block goes back to Claude in a `user` message. If this quick tool is part of a loop that also runs async (background) tools and it fails, answer the call with `"status": "failed"` and don't let the error end the loop.